**Absent versus null in an Anthropic Java SDK response**

*My logging needs to tell "the Claude API left this field out" from "the API sent null". Can the Java SDK show the difference?*

Yes, through `JsonField`, the raw value that a property's `_`-prefixed method returns. `isMissing()` is true when the property is absent from the JSON response. `isNull()` is true when the property was set to literal null.

```java
import com.anthropic.core.JsonField;
import java.util.Optional;

JsonField<String> id = client.messages().create(params)._id();

if (id.isMissing()) {
    // absent from the JSON response
} else if (id.isNull()) {
    // set to literal null
} else {
    Optional<String> jsonString = id.asString();
}
```

When a value is present, `asString()` checks whether it was provided as a string and returns an `Optional<String>`. The methods `asNumber()` and `asBoolean()` do the corresponding check for numbers and booleans.